The last time Mr. Okafor raised AI at a faculty meeting, half the room went quiet, a few teachers argued, and nobody tried anything afterward. As assistant principal, he wants the next session to let people speak frankly and then end with each of them doing something concrete.

That arc matches the Claude Academy course AI Fluency for pK-12 Train the Trainer. The course explores how to bring the 4D Framework (Delegation, Description, Discernment, and Diligence) to a room full of teachers. Its range runs from opening an honest conversation about AI to committing to a real task. Mr. Okafor can take the course to prepare both ends of his session: the candid discussion at the start and the commitment to a real task at the close.